# The life of a cached credential in Claude Desktop on 3P

A credential helper is an executable on the user's machine that prints an inference token to stdout. Administrators point Claude Desktop on 3P at it with the `inferenceCredentialHelper` key. Two further keys control how long a result is kept and how long the helper may take to produce one.

**Cache time.** After a successful run, Claude Desktop stores the helper's output for the number of seconds in `inferenceCredentialHelperTtlSec`. The default is 3600, which is one hour.

**Checking before each turn.** Ahead of every turn, the app looks at the cached credential's expiry. If the credential has already expired or is close to expiring, Claude Desktop runs the helper again and only then sends the turn. The user sees no sign-in prompt and does not have to relaunch the app.

**The exception for short cache times.** A TTL of 120 seconds or less turns the per-turn check off. In that range the helper runs again in only two situations: when the next session starts, or in the middle of a session when the inference provider rejects the credential. A very small TTL therefore does not make Claude Desktop fetch a new token before each turn.

**Run time.** Every invocation has a time limit, set in seconds by `inferenceCredentialHelperTimeoutSec`. It defaults to 60 and cannot exceed 600. A run that recovers a session mid-turn has an additional cap of 20 seconds.

This configuration spells out the two defaults:

```json
{
  "inferenceCredentialHelper": "/opt/corp/bin/corp-cred-helper",
  "inferenceCredentialHelperTtlSec": 3600,
  "inferenceCredentialHelperTimeoutSec": 60
}
```

The TTL describes how long a token is reused, and the timeout describes how long one execution of the helper may last.